**Should my tutoring agent have checker subagents?**

*Accuracy is everything for my math tutor on Claude Managed Agents. I figured the best practice was three solver agents plus an auditor that grades the result. True?*

It isn't. In Claude Managed Agents (beta), an agent that handles questions or problems one at a time, such as a tutoring solver, a support agent or Q&A over documents, should work out each answer itself. Skip the roster of additional solvers, checkers, voters or auditors that redo or grade the same answer. Every extra pass multiplies the cost of every answer, and the advice stands however heavily accuracy is stressed.

Better levers are the right documents and tools, a `system` instruction to check its own work, and higher effort. If a checker is explicitly requested, build it and state what it adds to each answer's cost.